**Q: Where do answers from the `/product-legal:is-this-a-problem` skill usually go, and are they treated as legal advice?**

They usually go to Slack. The is-this-a-problem skill, part of the product-legal plugin in Anthropic's claude-for-legal GitHub repository, treats Slack as the common case for its output. The skill handles the quick question a product manager sends to legal and sorts it into fine, needs a look, or hold. Although those replies are short, the skill states that "Slack triage replies are internal legal advice." That classification is why it also covers what to do when a reply gets pasted somewhere broadly shared with non-legal people. The plugin's README adds that every output is a draft for attorney review, not a legal conclusion.